A joint account, a trust account and an account held under a maiden name share one trait: all of them can be part of a household even though the name on them doesn't match a household member's. Where a system such as a custodian has no household object, reading its data won't reveal which accounts go together, so the advisor has to say. That reasoning appears in `account-only-systems.md`, a rule file in Anthropic's Claude for Financial Advisors plugin.